**The `401` for an access token in linked billing**

A `401` for an access token has one form on both Claude API endpoints, `/v1/messages` and `/v1/chat/completions`. It uses the `/v1/messages` error form and carries its request ID in the `request-id` header. This applies to linked billing, the beta Claude Platform OAuth feature in which a request can authenticate with a linked customer's access token. It departs from the usual behavior of `/v1/chat/completions`, where refusals set `error.type` to `invalid_request_error` and put the ID in `x-request-id`.